Catching sensitive content before a Claude Code session is shared means reading its tool calls as well as its messages, and opening the row of every subagent Claude used. On claude.ai and in Claude Desktop, the tool calls are expanded through the **⋯** menu that follows the session title. Choose **View options** or **Transcript view** there, going through **More** first when neither is listed, and then pick the **Verbose** view.